**Anthropic Java SDK 2.22.0**

Version 2.22.0 of the Anthropic Java SDK was published on 2026-04-08 with two features. The first was API support for Claude Managed Agents. The second concerned the SDK's Amazon Bedrock integration, which gained a new client named the Bedrock Mantle client.